A community organizer attended a Model Context Protocol (MCP) review meeting where most of the maintainers present liked a proposal. He is about to announce in a newsletter that it passed.

He should wait for the recorded tally. On a Specification Enhancement Proposal (SEP), a majority of the maintainers attending a meeting is not sufficient on its own; acceptance takes more than half of the Core Maintainers voting in favor. The eligible voters are all current Core Maintainers, including Lead Maintainers, while emeritus members cannot vote. Abstentions and absences do not count as votes in favor, so a proposal that is popular at a thinly attended meeting can still fall short once the seven-calendar-day vote closes.